Where is the HTTP status when a Claude API call in Go hands back only `err`? It has to be unwrapped first. Declare a variable of type `*anthropic.Error`, call `errors.As` with the error and that variable's address (note the `&`), and check the boolean result. A true result gives access to the field `StatusCode`; a false result signals a transport-level error instead.

```go
_, err := client.Messages.New(ctx, params)
var apierr *anthropic.Error
if errors.As(err, &apierr) {
    fmt.Println(apierr.StatusCode)
}
```